Roughly once a week, a service that translates industrial equipment manuals with Claude gets back a response that holds no translation at all, or only the first few paragraphs. Nothing crashed, and the developer suspects a parsing bug.

The cause can be a refusal. On Claude Platform, safety classifiers are checks that run on both requests and responses. When one of them declines a request, the Claude API returns a refusal, which is a normal response that contains no answer or only part of one.

The translation service has two jobs to do. First, it must detect the refusal, which shows up as `stop_reason` set to `refusal`. Second, it can fall back, meaning that it sends the same request to another model. Falling back usually produces an answer, though it isn't guaranteed.